**The router in the support-desk as-tool run**

In the support-desk example of anthropics/single-agent-loop-kit, the main agent is a router that is shown a `delegate` list of subagents. The example run of 2026-10-09 gave it a different path to one of them: `diagnostics` became a tool call, which is step 4 of the kit's runbook. The run's README lists several limits that follow from how the router was set up.

The first concerns order. This was the run's only change, and it came out of worklist order, ahead of any fold, so the router remained a router. Since its prompt forbids answering the customer, the session had to add one sentence allowing it to ask for a serial number.

A second limit is verification. Step 4 asks that the main agent check the conclusion against data. The router has no data tools, so it could not, and the evidence list inside the `diagnostics` result was all it had.

The old route is a third matter. The same change removed `diagnostics` from both the `delegate` list and the router's prompt, so the router could no longer see that route when v1, the changed variant, was scored. The dispatch code is still on the branch and would run `diagnostics` if asked. Nothing except the list shown to the router keeps the route closed, and the person chose to leave the branch exactly as it was scored.

Offline runs show that the old route still works. The example's offline stand-in has router rules that know only `delegate`, so with `as-tool-diagnostics.diff` applied it keeps sending device tasks down that route. Five unit tests in the diff covered the tool path offline, and the paid run was its first contact with a model.